**Configure key**, the first step of the AWS KMS console's key wizard, sets four options that customer-managed encryption keys (CMEK) on Claude Platform on AWS depend on:

* **Key type:** Symmetric
* **Key usage:** Encrypt and decrypt
* **Advanced options > Key material origin:** KMS
* **Advanced options > Regionality:** Single-Region key

Confirm all four before clicking **Next**. Regionality matters again when the key is added in the Claude Console, because Anthropic rejects multi-Region keys.